**Q: I'd like Claude Code to pause and ask me before certain shell commands run. How would a mod do that safely?**

Await `$.ui.ask` inside a `tool.call` hook, passing the question and an array of labels. The tool call waits for the answer. Start from the refusing answer, so a question nobody answers blocks the command:

```javascript
on('tool.call', { tool: ['Bash', 'Monitor'] }, async ($, e, next) => {
  if (!/\bgit\s+reset\s+--hard\b/.test(e.command ?? '')) return next(e)
  let answer = 'Refuse'
  try {
    answer = await $.ui.ask('Run this command? ' + e.command, ['Run it', 'Refuse'])
  } catch {
    // Dismissed, or a claude -p run
  }
  if (answer !== 'Run it') {
    return { deny: 'The user declined this command. Ask before trying a different approach.' }
  }
  return next(e)
})
```

After `Run it`, the usual permission check still runs. Claude Code skips a hook that throws or times out, so chain a `.catch` handler onto the registration that `on` returns if the command should be refused then.